**The YAML layout of `pricing.models`**

A `pricing.models` entry nests the model ID under `pricing:` and `models:`, and then the two quoted prices, in US dollars per million tokens:

```yaml
pricing:
  models:
    acme-sonnet:
      input: "3"
      output: "15"
```

On a self-hosted Claude Managed Agents server, such an entry is needed for an added or mapped model ID that doesn't start with a known model's ID. Without a price for each of its models, a session can't be given a budget.